**Q: Just want a short curl to paste. How do I check the token count of one message for Claude Opus 5.5 on Google Cloud, Google managed?**

This pared-down call to the Token Count API (beta Messages API) counts a single user message without creating a Message:

```bash
curl https://aiplatform.googleapis.com/v1/projects/$ANTHROPIC_VERTEX_PROJECT_ID/locations/global/publishers/anthropic/models/count-tokens:rawPredict \
    -H 'Content-Type: application/json' \
    -H "Authorization: Bearer $(gcloud auth application-default print-access-token)" \
    -d '{"anthropic_version": "2026-10-21", "model": "claude-opus-5-5", "messages": [{"content": "Hello, world", "role": "user"}]}'
```

Before running it, set `ANTHROPIC_VERTEX_PROJECT_ID` to your Google Cloud project ID and make sure the gcloud command prints an access token. The body has three fields: `anthropic_version`, `model` and `messages`. Replace `Hello, world` with your own text, and add `system`, `thinking` or `tools` to the body if your request uses them.